The `setup` component belongs to the tunnel stack for MCP tunnels in Claude Enterprise, and its network destination is `api.anthropic.com` on 443 TCP. It uses that connection on each run with a setup token. The first run is not the only one that counts: a later CA (certificate authority) replacement is also such a run and needs the same outbound access.